**What is `ANTHROPIC_AUTH_TOKEN` for?**

*I found this variable in a pipeline that runs our .NET service. I only knew about the API key one. Does the Anthropic C# SDK even read it?*

Yes. `ANTHROPIC_AUTH_TOKEN` is the environment variable behind the `AuthToken` property of `AnthropicClient`, and a client created with `AnthropicClient client = new();` picks it up. The value is an access token, such as one issued by Workload Identity Federation. That is a different kind of credential from a Developer API key, which goes in `ApiKey` (`ANTHROPIC_API_KEY`).

`AuthToken` has no default value. Should more than one credential source be available to your service, the SDK's credential precedence decides which is used.